**Annotated Python: one function for every failed browser call**

An application that handles the Claude API's browser use tool (`browser_toolset_20260801`) itself must answer Claude's calls to member tools such as `left_click`, `type` and `key`. This Python helper builds the error results as plain dictionaries:

```python
def browser_error(tool_use_id, message):
    return {
        "type": "tool_result",
        "tool_use_id": tool_use_id,
        "toolset_name": "browser",
        "is_error": True,
        "content": message,
    }

SKIPPED = "Not executed: an earlier action in this turn failed."

def stale(ref):
    return (
        f"Error: {ref} is stale or not found on the current page. "
        "Re-read the page to get fresh references."
    )
```

**The `toolset_name` line.** The value is hard-coded because the API demands exactly `"browser"` on results that answer member calls and returns `invalid_request_error` when it is absent or different. The helper must not be reused for the application's other tools, since `toolset_name` on a result for a non-member call is rejected as well.

**The `message` parameter.** It has no default, which forces each caller to describe the failure. Claude reads this text and adjusts its next step. A message stating that navigation to a given URL timed out after 30 seconds and that the page may be unavailable is usable, whereas `Error: navigation failed` leaves Claude with nothing to act on.

**The `stale` function.** It covers a stale or unknown element reference such as `ref_3`, naming the reference and the recovery step.

**The `SKIPPED` constant.** Once a call in a batch fails, the executor passes this text to `browser_error` once for each remaining call in that turn. Dropping those calls silently isn't an option: an earlier member `tool_use` that has no matching `tool_result` causes an `invalid_request_error`.